On Monday mornings, Kenji reports to his founders on how their language-learning startup's referral effort is doing. He needs the numbers, and he also wants a look at the current design and the emails, without changing anything.

Five tools in the GrowSurf plugin for Claude are named for retrieving campaign data, each beginning with `growsurf_get_`. The campaign itself comes from `growsurf_get_campaign`. Two tools cover analytics: `growsurf_get_campaign_analytics` and `growsurf_get_campaign_activation_analytics`. For design and emails, the plugin has `growsurf_get_campaign_design` and `growsurf_get_campaign_emails`. The plugin's Claude marketplace listing names reading analytics among the things Claude can do with it. Kenji connects his GrowSurf account, chooses the program he reports on, and asks Claude for the information.